More verbose logs from the Anthropic Java SDK come from the value `debug`, while `info` is the value that enables logging with less detail. The choice is made through an environment variable. A developer investigating Claude API calls from a Java application can pick the verbose level by exporting it in the shell, under the variable name `ANTHROPIC_LOG`:

```bash
export ANTHROPIC_LOG=debug
```

The less verbose setting is `export ANTHROPIC_LOG=info`.